Task 3 (Valuation Analysis) of the initiating-coverage skill in Anthropic's financial-services repository depends on the Excel financial model built in Task 2. From that model it requires five years of projected free cash flow (FCF), with unlevered FCF as the input to the discounted cash flow (DCF) analysis, along with revenue projections, EBITDA projections and terminal-year metrics. When Task 2 is unfinished, the skill instructs Claude to stop immediately and inform the user that Task 2 (Financial Modeling) must be completed first. Creating placeholder valuations is forbidden.